Sommeliers using a restaurant wine-list builder can skip a slow vintage lookup. Whenever they do, the list stays half-finished, and the developer has been restarting the whole job to get it moving.

The builder uses Claude Managed Agents (beta). The lookup runs in a child thread, a session thread that belongs to a subagent, and the skip button sends `user.interrupt` to it. Normally a child sends the primary thread's agent a report when its turn ends. An interrupted child sends no such report. While the primary thread's agent is waiting on that child, it begins no new turn until something else arrives.

Two things can restart it: a report from another thread, or a `user.message` from the client. Restarting the job is unnecessary. After the interrupt, the app can send a `user.message` saying that the vintage lookup was skipped and that the list should be finished without it.